Priya, a data analyst on her company's Enterprise plan, writes a personal plugin for Claude Code and hopes it can loosen judgments on tool calls so that her work gets waved through. Her hook on the `tool.judge` event makes verdicts stricter without trouble, but her attempts to make them more permissive don't hold.

The cause is sec-default, a mod that ships inside Claude Code. A mod is a plugin whose behaviour lives in a hooks module, and sec-default sits outermost for Team and Enterprise organizations, keeping the organization's controls out of reach of the plugins a person installs. Those plugins run in the user tier. At `tool.judge`, sec-default lets a user-tier plugin only tighten the verdict. There is one exception: Priya's plugin may allow a call that it made itself. For any other call, it can tighten but not loosen.